`organization_id`, the query parameter for reading a linked organization through the Claude Enterprise Plugins API, has defined error responses. A `404` means that the named organization is not under the key's parent, or that the API is not available to it. A key that can't read linked organizations also gets `404` when it names an organization other than its own. A value that is neither a UUID nor an `org_` ID returns `400`.